A home-automation assistant learns about a new device midway through a chat and needs a tool that did not exist when the conversation started. The developer currently rebuilds the `tools` list, which changes what preceded the model's earlier thinking.

Under preserved thinking, a changed tool set is an edit (`tool_set_changed`). Defining a tool inside a message, beta `inline-tools-2026-09-15`, provides an append-only form, so it suits this case if the deployment platform has it.

The beta is documented for four platforms: the Claude API, Claude Platform on AWS, Claude Models on Google Cloud (Anthropic managed) and Microsoft Foundry. Claude in Amazon Bedrock (`bedrock-mantle`) and Google Cloud Vertex AI are absent from that list. A team on AWS or Google Cloud should confirm exactly which offering it uses, since each cloud has one listed offering and one that is unlisted.